**We automate plugin releases and I'd like to log scan results. Where do they show up, and in what shape?**

They appear in the `content_scan` field of the PluginVersion object that Create Plugin Version returns. That endpoint belongs to the Claude API's Plugins API, which is available to Claude Enterprise organizations only. A sample response carries three keys in the object, `assessment`, `reason` and `status`:

```json
"content_scan": {
  "assessment": "warn",
  "reason": "credential_exposure",
  "status": "completed"
}
```

In this case the scan's status is `completed`, its assessment is `warn`, and the reason given is `credential_exposure`. The whole `content_scan` value is null when the version has not been scanned, so your logging code needs to handle null before it reads any of those keys.